Suppose a Windows or Linux member of the closed Claude Science desktop app keeps work in a separate data directory, yet finds themselves signed out, with custom connectors' sign-ins and the keys and tokens under **Settings > Credentials** unreadable. Those are the results of wiping the default data folder, `%USERPROFILE%\.claude-science\` or `~/.claude-science/`. On every platform, such a wipe signs the member out and deletes environments plus any work held there, even work that predates the separate data directory.